**Decision guide: matching a recruiting task to the Greenhouse connector**

The official Greenhouse MCP server links Claude to a Greenhouse recruiting workspace through named tools. These cases match common tasks to what its Claude marketplace listing describes.

**When the task concerns a candidate or prospect,** Claude can search and update candidates, track education and employment history, manage tags and attachments, add notes, merge duplicates, and work with prospect pools. Related single-record tools include `add_candidate_note`, `create_attachment`, `create_applied_candidate_tag`, `anonymize_candidate` and `convert_prospect_to_candidate`.

**When one other record needs an action,** the single-record tools also include `create_application`, `create_approval_flow`, `activate_user` and `create_blocked_spam_source`.

**When many records must be created,** the server has bulk creation tools. Recruiting records use `bulk_create_candidates`, `bulk_create_jobs` and `bulk_create_openings`. The others are `bulk_create_users`, `bulk_create_custom_field_options` and `bulk_create_blocked_spam_sources`.

**When the task is organization setup,** Claude can manage users, job permissions, departments, offices and custom fields. Roles, sources, referrers, email templates, close and rejection reasons, and pay inputs are items that it can look up.

**When the wording of a request is unclear,** the listing's sample prompts show the style. One asks which candidates for the backend engineer role have been in the Onsite stage for more than two weeks. Another reads "Summarize the scorecards for Priya's final round", and a third asks Claude to create an opening for the new Design Lead role in the London office.